Who has to run a given tool call on the Claude API? If the response contains a `tool_use` block, the developer's code does, whether the tool was user-defined or uses an Anthropic schema as the Bash tool does; these are client tools. If the call is only reported, with its `id`, `name` and `input` visible, its outcome supplied by the API and no `tool_result` expected back, Anthropic executes it internally. Such calls appear as `server_tool_use` blocks and belong to server tools.